**Why BM25 excels at exact matches**

BM25 (Best Match 25), a lexical search algorithm for RAG (retrieval-augmented generation) systems, is strong at finding exact matches for three reasons given in Claude Academy's course "Building with the Claude API". It gives higher weight to rare, specific terms. It ignores common words that add no search value. It also focuses on term frequency rather than semantic meaning.